**Which linked organizations does a single ZDR acceptance leave out?**

*Experienced admin here. All our organizations are linked in the portal, and I want to know the gaps.*

With organizations linked in Anthropic's Verification Portal, an admin accepts the terms for offering zero data retention (ZDR) to end customers (your company's customers) one time, in an organization on the Claude API. That acceptance covers every linked organization set to **Customer use**, except HIPAA-ready ones.

Two gaps follow. A HIPAA-ready organization isn't covered, even when it's linked and set to **Customer use**. The stated coverage also extends only to organizations with the **Customer use** setting, so check that setting on each linked organization you offer ZDR from.